**Q: I'm writing an internal decision guide and planned to recommend Claude Platform on AWS to every team. Any exceptions I should list?**

List three, all of which point to Claude in Amazon Bedrock:

- The team needs Claude operated by AWS.
- The organization requires FedRAMP High.
- The organization needs AWS to be the sole data processor.

The last two come up for some organizations in regulated industries. Claude Platform on AWS is operated by Anthropic, and Anthropic is the data processor for inference inputs and outputs, even though authentication and billing go through AWS. Bedrock runs entirely on AWS-controlled infrastructure with AWS as the operating party, which is why it is the offering to use in those cases.